**How the build-connector skill handles a failed fetch**

The build-connector skill in Anthropic's Small Business plugin instructs Claude to keep two situations apart: "no records" and "could not fetch." The second must be surfaced to the owner, which prevents silent failure, meaning a connector that breaks without announcing it. The skill's example, built around a ServiceTrade connection, reads:

```
Work orders: unavailable — ServiceTrade returned an auth error. This is a
connector problem, not an empty queue.
```